**Q: Has Claude auto-connect left testing yet, and which plans get it?**

Anthropic announced in the Claude changelog that Claude auto-connect is generally available, and the plans it covers are eligible Team and Enterprise plans. The word "eligible" comes from Anthropic's own wording, so being on Team or Enterprise is the starting condition and the plan must also qualify. Auto-connect is the feature that connects an organization's members to supported apps on first use, without a sign-in screen, after an admin turns it on. Anthropic filed the changelog entry under the IT and admins department, with Team and Enterprise listed as the account types.